**`tool_use_id`: pairing a result with Claude's call**

`tool_use_id` is the field of a `tool_result` block that must match the `id` of the earlier `tool_use` block, the block in which Claude requested the tool. In the Claude Messages API, the `tool_result` block goes inside a message with the `user` role. Using Python, where `tool_use` is Claude's call and `result` is the tool's output:

```python
{
    "role": "user",
    "content": [{
        "type": "tool_result",
        "tool_use_id": tool_use.id,
        "content": json.dumps(result),
    }],
}
```